**I've wrapped the collection routes for Managed Agents secrets already. What's left at the level of one specific credential?**

For one credential, meaning a single secret inside a vault, the Claude Managed Agents API (beta) offers three methods on the path that carries both IDs:

```
GET    /v1/vaults/{vault_id}/credentials/{credential_id}
POST   /v1/vaults/{vault_id}/credentials/{credential_id}
DELETE /v1/vaults/{vault_id}/credentials/{credential_id}
```

`GET` is GetCredential and returns the credential's metadata. `POST` is UpdateCredential, and `DELETE` is DeleteCredential. Your wrapper functions therefore need two arguments, the vault ID and the credential ID. Two further actions use suffixes on this path rather than the path itself: `/archive` archives the credential and `/mcp_oauth_validate` validates an MCP OAuth credential, both through `POST`. Every one of these requests takes the `anthropic-beta: managed-agents-2026-04-01` header.